**Q: I use "Add from Google Drive" in Claude on the web all the time. Out of curiosity, which MCP idea is that closest to? I figured Claude was deciding to go grab my files, so a tool?**

The "Add from Google Drive" feature in Claude's web interface illustrates resources, the app-controlled primitive of the Model Context Protocol (MCP). Follow the steps and you can see who is in charge:

1. The application fetches a list of the available documents.
2. It displays those documents in the UI.
3. It injects the content of the selected document into the chat context.

Each of those actions is carried out by the application. A tool works differently, since Claude decides when to call it. Here the app gets data for its interface and then adds context to the conversation, the two typical purposes of a resource.